**Q: My TypeScript MCP server already has zod output schemas. I assumed I also have to hand-write matching interfaces for the return values. Is that right?**

No. In a Model Context Protocol (MCP) server built with the TypeScript MCP SDK 2.0.0 or higher, `z.infer` derives the TypeScript types from the zod output schemas, which are the definitions that tell clients what data a tool returns. The compiler then checks that your tool code returns matching data. The weather server tutorial does it this way, shown here with shortened schemas:

```typescript
import * as z from "zod/v4";

const alertsOutputSchema = z.object({
  alerts: z.array(z.object({ event: z.string(), area: z.string() })),
});
const forecastOutputSchema = z.object({
  latitude: z.number(),
  longitude: z.number(),
});

type Alert = z.infer<typeof alertsOutputSchema>["alerts"][number];
type Forecast = z.infer<typeof forecastOutputSchema>;
```

`Forecast` is the type of the whole forecast object, while `Alert` picks out a single element of the `alerts` array.